**My script prints `row.cost.amount` with a dollar sign and the numbers look huge. Also, how do I safely get the tag value out of each row?**

Those amounts are in cents, not dollars. For a Usage and Cost Analytics API cost report grouped by `tags.claude_apps[cost_code]` (beta, eligible Claude Enterprise organizations), each row's `group` looks like this:

```json
{ "tags": { "claude_apps": { "cost_code": "CC-4410" } } }
```

In the Python SDK, fall back to an empty dict and then walk down two levels:

```python
for row in rows:
    tags = row.group.tags or {}
    cost_code = tags.get("claude_apps", {}).get("cost_code")
    print(f"{cost_code}: {row.cost.amount} cents")
```

Here `rows` is the result of `client.beta.organization.analytics.cost.list(...)`, and `cost_code` is the example tag key.